The diff mod draws Claude Code's `/diff` pane from a fetch, its read of the repository's changes. In a repository with commits, a fetch usually reads the whole tree twice. The first read is one `git diff --numstat`, whose rows list the changed files and also give the totals. The second is one `git ls-files`, which finds untracked files. The hunks of the files shown usually take one more `git diff`, limited to those files' paths.